**I log the temperature most days, but I forgot a few and my list has holes in it. If I use the Graph Maker plugin, am I right that it leaves those days empty and doesn't make up values?**

Yes, according to Pagespool, the developer of Graph Maker. Its listing in the Claude marketplace says: "A missing reading stays a gap, and no number is changed." On Pagespool's description, the days you skipped show up as gaps in the graph, and the temperatures you did record are drawn with the values you gave.